**Standard data retention and Covered Models**

Standard data retention on a Claude API organization already satisfies the 30-day retention requirement for Covered Models, which are Claude Fable 5.2, 5.1 and 5, Claude Mythos 5.2, 5.1 and 5, and Claude Opus 5.6. An organization with a legacy zero data retention (Legacy ZDR) arrangement can meet the same requirement by enabling 30-day retention for a workspace and sending Covered Model requests from there.